**Making a Claude artifact private again**

Deleting the original chat may leave an artifact shared, so the certain route is deleting the artifact itself. To keep it and close access, work in Claude on the web or Claude Desktop. Open the artifact, click "Shared," and in the access menu beside "Copy link" pick "Only people invited." That change doesn't affect individuals you added or invited; each stays until you open their access level and choose "Remove." When nobody has been invited, the menu label becomes "Only you."